**`getMaxRenderableShareViews`, `getShareUserList` and `attachShareView`**

These media stream methods work together to render multiple share views in Zoom Video SDK for Web 2.2.10 and later. A share view is the rendered display of another user's shared screen. `getMaxRenderableShareViews()` gives the maximum number of share views that can be rendered, `getShareUserList()` lists the users who are sharing, and `attachShareView(sharer.userId)` returns an element to append to a container. The partner-built Zoom plugin in anthropics/knowledge-work-plugins combines them like this:

```javascript
const maxViews = stream.getMaxRenderableShareViews();
console.log('Can render up to', maxViews, 'share views');

const sharers = stream.getShareUserList();

for (const sharer of sharers) {
  const element = await stream.attachShareView(sharer.userId);
  document.getElementById('multi-share-container').appendChild(element);
}
```